**One code path in our chat service forgets to attach `diagnostics`. Does it matter if most of our Claude API requests have it?**

It matters for whichever request comes next. With cache diagnostics, the feature that explains prompt cache misses by comparing consecutive requests, the `diagnostics` object is the opt-in. The API saves a fingerprint only when a request includes it and keeps nothing otherwise. A turn sent through your forgetful path therefore leaves no fingerprint behind, and the following request has nothing from that turn to be compared with. Fix the path so that every turn sends the object, the first included. Use `"previous_message_id": null` at the start of a conversation, then the previous response's `id` from there on.